# How to tune a self-hosted runner in Claude Code 2.1.330

Version 2.1.330 of Claude Code, Anthropic's agentic coding tool, changed several controls on its self-hosted runner. These steps go through them in turn.

1. **Choose the starting folder.** Pass `--start-dir`, or set the environment variable `SELF_HOSTED_RUNNER_START_DIR`, to have Claude begin its work in a folder of a repository. Settings and hooks load the same way they would without the option.

2. **Check whether your `spawn-runner` hooks can overlap.** As of this release, a hook can start while earlier ones are still running. The ceiling is `--hook-concurrency`, counted per orchestrator, and it is 4 by default. If your hook can't run beside another, set the value to 1.

3. **Know what exit status 108 does.** When a checkout hook exits with status 108, the session's start is stopped at once and no other runners are tried.

4. **Read the two new timings on `/metrics`.** Both are measured in seconds and both begin at the work order:

```
claude_code_self_hosted_runner_order_to_registered_seconds
claude_code_self_hosted_runner_order_to_first_session_seconds
```

The first runs from the moment the work order is issued until registration is accepted, and it applies to runners that an orchestrator spawned. The second runs from the work order until the first session is handed over, and it applies to runners that were started for a session.